**Q: I'm setting up a new Zoom event subscription and apparently my endpoint has to answer some kind of challenge first. What am I supposed to send back?**

That is Zoom's URL validation challenge, which is required for new webhook subscriptions. It reaches your endpoint as an event named `endpoint.url_validation`. The Zoom plugin's meeting-events example (anthropics/knowledge-work-plugins) replies with JSON holding two fields. `plainToken` echoes the value in `req.body.payload.plainToken`, and `encryptedToken` is the hex HMAC-SHA256 digest of that token, keyed with your webhook secret.

```javascript
function handleUrlValidation(req, res, webhookSecret) {
  const hashForValidation = crypto
    .createHmac('sha256', webhookSecret)
    .update(req.body.payload.plainToken)
    .digest('hex');

  return res.json({
    plainToken: req.body.payload.plainToken,
    encryptedToken: hashForValidation
  });
}
```